**Am I right that ethics played some part in micro1 choosing Claude, and it wasn't purely a technical call?**

That's right. Anthropic's micro1 case study lists Claude's ethical foundation, aligned with micro1's values, as one of three factors in the recruiting company's choice, alongside technical understanding and straightforward implementation. Sydney Levin, Head of Partnerships at micro1, put it this way: "We really value Anthropic's commitment to ethical standards as a safety-minded research company." micro1 reached its decision after evaluating multiple AI models.